**Reviewing quotes, requesting rates and searching instant prices**

Quote requests and quotes are the subject of `rates_browse_quote_requests`, `rates_get_quote_request_details` and `rates_get_quote_details`. Asking for a rate has its own tool, `rates_request_rate`. Instant prices appear in the names of two more, `rates_search_instant_price` and `rates_evaluate_total_price_from_instant_price_search`. This group of six quote and pricing tools is part of the Flexport plugin listed in the Claude marketplace.